A data engineer, Samuel, likes to clear every small issue before he merges. After his third push, Claude's summary includes a count followed by the words "found and not posted", and he isn't sure what it refers to.

His repository has Code Review turned on, the managed service in which Claude reviews GitHub pull requests. When a later review starts on its own, it posts fewer low-priority findings. The sentence in the review body that ends "found and not posted" counts the nits and pre-existing findings it left out. A nit (🟡) is a minor issue worth fixing, and a pre-existing finding (🟣) is a bug that was in the codebase before this pull request.

Samuel can have them reported by posting `@claude review` as a new top-level pull request comment, which reviews the whole pull request again.